A technical writer at a help desk software vendor notices a gap. The company's connector for Claude has its own documentation, and its workflow instructions were just posted on GitHub, but people reading about the connector never learn that the instructions exist.

The connector is an MCP server, which gives Claude access to the service, and the instructions are a skill, which teaches Claude a workflow. Anthropic's "The Complete Guide to Building Skills for Claude" recommends that, after hosting a skill on GitHub, authors add a section to their MCP documentation. That section should do three things:

- Link to the skill
- Explain why using both together is valuable
- Provide a quick-start guide

The writer opens the MCP repo and adds a section with the GitHub link, a short explanation of the combined value, and quick-start steps.